Two weeks into the term, Owen withdraws from Secured Transactions and tells Claude to drop it from his study profile. He had already loaded the syllabus and an old exam.

Under the `/law-student:customize` skill of the law-student plugin, in Anthropic's claude-for-legal repository, one guardrail reads "Never delete a section." When a user wants to "drop" a class, Claude is told to offer to mark it with this label instead:

```
[Archived — retain seed materials]
```

Seed materials are the study inputs a student has supplied, such as syllabi, old exams, prior outlines and graded essays, and the label says they are kept. Claude is also told to explain what changes in flashcard and outline behavior once the class is archived, so Owen hears those effects as part of the offer.